**Why a daily usage query starts at midnight UTC (Python)**

Combining the current UTC date with `time.min` yields the start of the UTC day. The Claude Cookbook builds both ends of its one-day test query from that value:

```python
from datetime import datetime, time, timedelta

ending_at = datetime.combine(datetime.utcnow(), time.min)
starting_at = datetime.combine(datetime.utcnow(), time.min) - timedelta(days=1)
```

The purpose is alignment. Claude API token consumption comes back aggregated into fixed intervals, and snapping makes the requested range line up with the edges of daily intervals. The Messages Usage API calls these intervals time buckets.